A kindergarten teacher asks for an oral lesson and receives a plan with no worksheet. Down the hall, a history teacher's request comes back with a handout and a second packet of readings. The two compare notes and wonder whether something went wrong.

Both results fit the output contract of Anthropic's `k12-lesson-plan-creation` skill. Student materials, the student-facing pages, are produced only when students hold a printed page. A K-2 phonics or oral lesson may have none. A source-heavy lesson may have student materials and also a separate source packet.

The skill's subject file says what belongs on the student page, and the skill adapts that to the lesson. Any other page the lesson needs, such as cards, a sorting mat or a template, ships with the package, so the kindergarten lesson would still include its cards if it depended on them.